"Assessment and next steps" is the final part of the Claude Academy course "Model Context Protocol: Advanced Topics". It comes after the parts "Core MCP features" and "Transports and communication". Two items are listed in it: a quiz titled "Assessment on MCP concepts" and a completion badge. MCP is the abbreviation for Model Context Protocol, the subject of the course.